**Choosing a Canopy schema when many records are involved**

Several Zod schemas in the Canopy build plan (`prompts/canopy/BUILD_PLAN.md`, in Anthropic's archived riv2025-long-horizon-coding-agent-demo repository) deal with groups of records rather than a single one. The right choice depends on what the request or response does.

**If the caller asks for one page of a list, use `PaginationSchema`.** Its `page` is an integer of at least 1 and defaults to 1. Its `limit` is an integer from 1 to 100 and defaults to 50. A `sortBy` string is optional, and `sortOrder` is 'asc' or 'desc', defaulting to 'desc'.

**If the response is one page of a list, use `PaginatedResponseSchema`.** It is a generic function with the signature `<T extends z.ZodTypeAny>(itemSchema: T) => z.object({...})`. Whatever item schema it receives becomes the element type of `items`, and the wrapper adds `total`, `page`, `limit` and `hasMore`.

**If the caller is searching, use `SearchQuerySchema` and `SearchResultSchema`.**

```typescript
export const SearchQuerySchema = z.object({
  q: z.string().min(1),
  projectId: z.string().uuid().optional(),
  type: z.enum(['issues', 'projects', 'all']).default('all'),
  limit: z.number().int().min(1).max(50).default(20),
});
```

The search limit is tighter than the pagination limit: at most 50 rather than 100, with a default of 20 rather than 50. The result shape also differs from the paginated wrapper. `SearchResultSchema` returns separate `issues` and `projects` arrays, each defaulting to empty, plus a `total`.

**If the caller is changing several issues at once, use `BulkUpdateIssuesSchema`.** It takes `issueIds`, an array that must contain at least one UUID, and a single `update` object validated by `UpdateIssueSchema`, the schema for edits to an issue.